**Troubleshooting: every citation checks out, yet the Outcomes grader returns `needs_revision`**

*Applies to:* Claude Managed Agents (beta) sessions that use Outcomes, where a grader agent checks a writer agent's artifact against a rubric.

*Symptom.* The feedback says all citations are live, the quotes match, and they support their claims, but the verdict sends the writer back to revise.

*Cause.* Citation checks can be just one part of a rubric, and other criteria may still be unmet. The Claude Cookbook's example, a research brief on EV fast-charging economics, hit this twice. All six citations passed on both occasions, while criteria on quantification and source type had not been satisfied: the first draft gave no figure for demand charges and cited a news article for an operator's net loss, and the second cited a press-release exhibit.

*Diagnosis.* Read the grader's `explanation`. The server surrounds it with boilerplate: an opening that starts "An independent grader found", a per-criterion marker of "(met)", "(partially met)" or "(not met)", and a trailer that starts "Please revise your work". This Python helper removes both ends with `re.sub`:

```python
import re

def render_feedback(fb: str):
    s = re.sub(
        r"^An independent grader found.*?:\n\n- .*?\((?:partially |not )?met\): ",
        "",
        fb,
        count=1,
        flags=re.S,
    )
    s = re.sub(r"\n\nPlease revise your work.*$", "", s, flags=re.S)
    print(s)
```

*Resolution.* In the example, the rejections were the rubric doing its job. It demanded "a $/kW figure or a % of operating cost" and "the SEC filing itself, not a press release", lines that a grader can check. The task wording alone, "cover demand charges" and "named-operator economics", would have passed both flawed drafts.